Marta is writing her first request to let a release job trade its identity token for Claude API access, and she wants to know the smallest body that will be accepted.

She is calling the beta Create Federation Rule endpoint, `POST /v1/organizations/federation_rules`, with an `org:admin` OAuth token. Five body parameters are required: `issuer_id`, `match`, `name`, `oauth_scope` and `target`. The optional ones are `applies_to_all_workspaces`, `attributes` (not yet supported), `description` (up to 2000 characters), `token_lifetime_seconds` and `workspace_id`. One of them is conditional: `workspace_id` is required unless `applies_to_all_workspaces` is true. A body for a single workspace therefore has six fields:

```json
{
  "issuer_id": "fdis_01SDCCSbTxrXDpWc1phhtcfK",
  "match": {
    "claims": {
      "repository_id": "123456789",
      "repository_owner_id": "987654321"
    }
  },
  "name": "prod-deploy-pipeline",
  "oauth_scope": "workspace:developer",
  "target": {
    "service_account_id": "svac_01SDCCSbTxrXDpWc1phhtcfK",
    "type": "service_account"
  },
  "workspace_id": "wrkspc_01AbCdEfGhJkLmNpQrStUvWx"
}
```